# How to plug reported earnings into a model with the model-update skill

These instructions follow Step 2, Plug New Data, of the model-update skill in Anthropic's anthropics/financial-services repository, together with the cautions that the skill attaches to the work. They apply after a company releases earnings.

**1. Fill in the actuals table.** Each line item gets the prior estimate, the reported actual, the delta between them and any notes. The template looks like this:

```
| Line Item | Prior Estimate | Actual | Delta | Notes |
|---|---|---|---|---|
| Revenue | | | | |
| Gross Margin | | | | |
| Operating Expenses | | | | |
| EBITDA | | | | |
| EPS | | | | |
| [Key metric 1] | | | | |
| [Key metric 2] | | | | |
```

The last two rows are placeholders for key metrics.

**2. Update the segments, if segment detail applies.** Each segment's revenue and margin are refreshed, and any shift in segment mix is noted.

**3. Refresh the balance sheet and cash flow items.** Four are listed: cash and debt balances, share count (including buybacks and dilution), capex actual versus estimate, and working capital changes.

**4. Give share count proper attention.** The skill warns that share count matters, because dilution from stock compensation or converts, or buybacks, can materially affect earnings per share (EPS).

**5. Label the basis of the numbers.** Non-recurring items are noted, along with whether the estimates are GAAP or adjusted.

**6. Reconcile before forecasting.** Claude is told always to reconcile its estimates to the company's reported figures before projecting forward.